A history teacher asks Claude Cowork to pull articles from a magazine site he subscribes to. A browser opens beside the task and shows a sign-in page, although he is logged in to that same site in his usual browser.

This is expected. The built-in browser in Claude Cowork, which lives in the Claude Desktop app, is separate from his own browser. Claude doesn't see his saved logins unless he chooses to import them.

He has two ways forward. The "Import cookies" button, offered the first time the built-in browser opens, brings logins over site by site from Chrome, Edge or Firefox on macOS, or from Firefox on Windows and Linux (beta). He can also sign in within the panel. In both cases, the login is available to Claude in future Cowork sessions on that computer.